Sending `depth=2` to the Claude Managed Agents endpoint `GET /v1/memory_stores/{memory_store_id}/memories` returns a `400` error under the list rules introduced on July 2, 2026, which allow only `0`, `1`, or no `depth`. Under those rules `path_prefix` needs a trailing `/` and no longer matches substrings, only whole path segments. The server fixes a stable order and disregards `order` and `order_by`. Cursors obtained before switching don't work afterward, so paging begins again at page one. These rules came with the `agent-memory-2026-07-22` beta header.